A string starting with `fdrl_`, such as `fdrl_01SDCCSbTxrXDpWc1phhtcfK`, has the form of the federation rule identifier shown in the Claude API's sample response for updating a rule. Federation rules link external OIDC identities to Anthropic and mint OAuth access tokens for their target. The identifier appears under the key `id` in the object returned by Update Federation Rule, a beta endpoint at `POST /v1/organizations/federation_rules/{federation_rule_id}`. Only an `org:admin` OAuth access token can call it, since Admin API keys are not accepted.